# Design note: which setting wins when Claude Desktop and Claude Code overlap

SSH settings for Claude Desktop Code sessions can come from three places: the Claude Desktop configuration, Claude Code's managed settings, and a user's own Claude Code settings. The rule for combining them differs by key.

**Connections are merged.** `sshConfigs` lists named SSH connections, each with an `id`. The environment picker shows Claude Code's connections together with those in the Claude Desktop configuration. Suppose both administrator sources define `build01`. The picker shows a single connection for that `id`, and it is the Claude Desktop one.

**A user's settings can override a managed connection.** The app lets users add connections but gives them no way to edit or delete a managed one. Outside the app the situation is different, because a connection with the same `id` in the user's own Claude Code settings replaces the managed connection. An administrator can't treat a managed entry as fixed for that reason.

**Turning off local sessions needs only one `true`.** `disableDesktopLocalSessions` turns off Code sessions that run on the device. It exists in Claude Desktop's configuration, and Claude Code has a key of the same name. When both are set, neither source outranks the other: `true` in either one turns local sessions off.

**Adding Claude Code managed settings has a side effect.** New Claude Code managed settings can replace Claude Desktop's policy, and that includes the sandbox. An administrator who creates them to hold one key, such as `disableDesktopLocalSessions`, may change more than that key's behavior and should plan the change with this in mind.